**Give the tool a few seconds, then decide**

A report generator sometimes returns quickly and sometimes takes minutes. An application on the Claude Messages API can start it and watch briefly. If the output is ready, it goes back as an ordinary result. If not, the application replies with `status: "running"` and sends the output later. A tool that is always slow can get that reply on every call. Both approaches work because async tools are decided per call, with nothing in the tool's definition marking it as async.